**Which C# SDK release brought the newer code execution tool**

A C# developer who wants to give Claude the code execution tool whose identifier ends in `20260120` should look at the Anthropic C# SDK release dated 2026-06-18. That release was version 12.30.0, and it introduced support for the tool under its full name, `code_execution_20260120`. Version 12.29.0, from 2026-06-09, came before this addition.